**Getting a signature or initials onto a PDF page**

To put a user's signature or initials on a PDF, Claude needs an image file and a location. It first asks for the image path. The location comes either from a signature-type entry in `formFields`, the list of fillable fields that `display_pdf` returns when opening the document, or from asking the user for a page and position. Claude then places the picture through `interact` → `add_annotations` with `type: "image"` at those coordinates and checks the outcome with `get_screenshot`. The mark is visual only, not certified or cryptographic. These four steps come from the `view-pdf` skill of the PDF Viewer plugin in anthropics/knowledge-work-plugins on GitHub.